**We connect Claude Code to a few MCP servers. With ZDR on, is the data they handle covered? Anything else I should know is still retained?**

Zero Data Retention (ZDR) for Claude Code on Claude for Enterprise does not cover data processed by MCP servers, third-party tools, or other external integrations. You have to review the data handling practices of each of those services independently, because your organization's ZDR status says nothing about them.

Administrative data is another category that remains. User and seat management information, such as account emails and seat assignments, is retained under standard policies even with ZDR enabled. ZDR's scope is the model inference calls made through Claude Code.